**Exchange account variables for `updateBatchInternalAccounts`**

The TRES `updateBatchInternalAccounts` mutation, as called by the tres-wallets-upload skill in the TRES Finance plugin for Claude Code, takes these variables for each exchange account:

```json
{
  "name": "<accountName>",
  "identifier": "<accountName>",
  "parentPlatform": "<EXCHANGE_ID_UPPERCASE>",
  "tags": ["<tag1>"],
  "enforceCollectTransactions": true,
  "platformKeys": "{\"api_key\": \"...\", \"api_secret\": \"...\"}"
}
```

Both `name` and `identifier` hold the account name, since exchanges have no blockchain address. `parentPlatform` is the exchange `id` uppercased, so `binance_exchange` becomes `BINANCE_EXCHANGE`. The skill also sends `tags` and sets `enforceCollectTransactions` to `true`.